Dan Ninerell, founder of Modern Classical Chefs in South Jersey, New Jersey, said on the first leg of Anthropic's Claude SMB Tour: "I made $20,000 in the last month and a half using Claude to do these professional proposals." Bill Hood, co-founder of the five-person company TruckingMBA in Chattanooga, Tennessee, spoke on the same leg. He said his team tells Claude what the end goal is, and then "It goes and tests, and 90% of the time it gets it right."